**Which Claude Code sessions need you before they can continue?**

A background session in Claude Code that finished its turn and awaits your next instruction is not stuck, so its `state` reads `done`, with a live process or without one. A session that is held up by an unanswered question, a permission or sandbox decision, an expired login or similar error only you can fix, or the lack of a first prompt reads `blocked`. A script that polls `claude agents --json --all` (agent view, research preview) to find stalled sessions should look for `blocked`.